Reviewing a supplier-discovery agent for a furniture maker, an engineer spots two choices in the code feeding `claude-mythos-5-1`. Addresses pass through untouched, while titles get backslashes added before every quotation mark.

For the browser use tool (`browser_toolset_20260801`), that is backwards. Titles and URLs in the `browser_state` block, which reports open tabs, come from the page and become text Claude reads, so both are a prompt-injection surface. The API treats them differently, however.

Tab URLs are rendered verbatim. Sanitize page-supplied URLs before putting them in `tabs`.

Titles have their double quotes and backslashes escaped by the API at render time. A title such as `48" Oak Panels` should not be pre-escaped, or it reaches Claude double-escaped. That escaping doesn't vet the content, so truncating or dropping a suspicious title remains worthwhile.